`CMA_SANDBOX_WORKSPACE_KEEP` is a setting in the `.env` file of a Docker Compose deployment of self-hosted Claude Managed Agents. It sets the idle limit for `/workspace` volumes, which store sessions' files, and its default is 7 days. A volume that is past this limit can be deleted, and idle time can keep counting toward the limit while an agent is paused.